**A teammate wants an admin key with Claude Tag write access for some automation. I set up our host blocks myself, so their script can't touch those, right?**

It can, unless those entries are read-only. With the Claude Tag API (beta, Claude Enterprise organizations only), an Enterprise Admin API key holding the `write:claude_tag` scope can delete block entries that aren't read-only, no matter who added them. The same key can create allow entries for hosts. Both actions can widen Claude's network access, since domain entries in a Claude Tag Bundle are the rules that allow or refuse Claude's requests to hosts. Keep the set of people who hold such a key small. If the automation only audits entries, reading needs `read:claude_tag`.